alert-triage is a skill in the Rootly plugin for Claude, meant for pages and alerts. It assesses either a single Rootly alert or an alert group and then recommends one of four outcomes: opening an incident, attaching the alert to an existing incident, waiting with a clear recheck condition, or dismissing verified noise. The /alert slash command is an alias for it.